An IT administrator new to agent building has the customer-support breakout from Anthropic's agent-sdk-workshop repository running. The exercise is a tier-1 support agent with four open tickets, and he is not sure what to type that would reveal anything about its quality.

The breakout suggests four test prompts:

- "Work through all open tickets in priority order."
- "Triage T-1050. The customer sounds angry — be careful."
- "Is T-1048 something I can fix or does it need engineering?"
- "Draft a reply to T-1049 that's friendly but takes under 10 seconds to read."

The first covers the whole queue. The second targets the billing complaint that looks like a duplicate charge but might not be. The third concerns the Enterprise SSO problem with a churn-risk customer, and the fourth asks for a short answer to a simple self-serve question.